**Reading `trajectory/scores.tsv` from a page script**

`trajectory/scores.tsv` is where a custom hillclimb results page gets its per-case scores. The report builder in the `claude-api` skill's eval tooling, the one that generates `report.html`, writes this file, so the builder runs before the page's own script does. One fallback exists. With neither `node` nor `bun` available to run the builder, the page script derives the scores from `results.jsonl`, calculated in the same way.